**Is `httpx2` a typo? I've always known the Anthropic Python SDK to use `httpx`.**

It's not a typo; the library depends on your SDK version. Version 1.0 and later of the Anthropic Python SDK install `httpx2`, whereas versions before 1.0 use `httpx`. This matters when you stream replies from the Claude Messages API, because a dropped connection raises a transport error from that library. On version 1.0 or later, import `httpx2` and catch `httpx2.TransportError` together with `anthropic.APIError`:

```python
except (anthropic.APIError, httpx2.TransportError) as error:
```

That line closes a `try` block around your `client.messages.stream()` call. If your project is still on an earlier SDK release, use `httpx` in place of `httpx2`.